**Q: What does an explanation look like when my state's rule gives a different answer?**

The `bar-prep-questions` skill (Law Student plugin, Anthropic's claude-for-legal repository) tells Claude to state the split explicitly in a set format. It gives the correct answer, the reasoning under the Uniform Bar Exam (UBE)/majority rule, and the state rule with its answer:

```markdown
**Correct: C**

**Why C (UBE/majority rule):** [rule + application]

**Your jurisdiction (CA) diverges:** Under [California Evidence Code § X / CRPC Rule Y / CA Penal Code § Z], the rule is [jurisdiction-specific rule]. Under that rule, the answer would be [A/B/C/D].
```

An "On the bar exam" note follows, explaining which rule is the default on which portion. The last item is a one-line "Rule to remember" flagging the split.